Two project channels in an architecture firm's Slack get different behavior from Claude, and the operations developer has been clicking through settings by hand to work out why. She also wants new project channels configured by script.

The Claude Tag API handles both jobs. It became available in beta on October 23, 2026 for Claude Enterprise organizations, with the `experimental-claude-tag-2026-10-21` beta header. Its endpoints, under `/v1/organizations/claude_tag/`, read and change Claude Tag settings on Slack channels and on Slack workspaces. They also show which settings apply in a channel and where each one comes from, which lets her compare the two channels. Attaching Access bundles is done through the same endpoints.

Calls use an Admin API key that the primary owner creates in claude.ai with the `read:claude_tag` or `write:claude_tag` scope. The API is not available to Claude Platform (Claude Console) organizations.